**Hundreds of turns in, most of the transcript is search results nobody needs**

*Our research agent runs for ages on the Claude API. I'd like to shed the dead weight, but I want the back-and-forth of the conversation left recognizable. Is there a feature for that?*

Context editing fits this case. As a long-running agent accumulates turns, it clears stale tool results and thinking blocks from the transcript. It is meant for when old tool outputs are no longer relevant and you want a lean transcript without losing the conversation structure. Cleared content is removed, with no summary in its place. The feature is in beta (`context-management-2025-06-27`). Claude Opus 5.6 and Claude Sonnet 5.6 aren't warned before tool results are cleared, so test that they save what they need to memory in time.